Claude can process only so much text, and that limit is hard. It matters most for the simplest way of asking questions about a document, where the developer pulls out every bit of text and stuffs it into the prompt next to the user's question. If the document is too long, this method fails. Including everything is the basic alternative to Retrieval Augmented Generation (RAG), which instead includes only the relevant sections.